Claude Code may say that a login could not be stored, with `Couldn't save your login`, or ask for a fresh sign-in with `Sign in again to take your previous account or API key off the config file.` It can also report no active login through `Not logged in · Please run /login`. To find recovery steps for any of the three in the Claude Code error reference, look under authentication errors.